**Moving memory-writing code away from Python**

Code that writes entries into a Claude Managed Agents memory store (beta) changes shape depending on the target language. Ruby needs no new method name, since it shares `client.beta.memory_stores.memories.create()` with Python. Rust turns each step into a call, giving `client.beta().memory_stores().memories().create()`. In Go and C# the `path` and `content` fields become `Path` and `Content`, and edits go through `client.Beta.MemoryStores.Memories.Update()`. For adding an entry, C# has `client.Beta.MemoryStores.Memories.Create()` and Go has `client.Beta.MemoryStores.Memories.New()`.